**Finance asked me to justify our choice of Claude model. What criteria does Anthropic's own model comparison use?**

Two: capability and cost. The Models overview on Claude Platform compares Claude models along those two lines, which gives you both halves of the argument, namely what a model can do and what you pay for it.

The model is a value set in each Messages API request. This Java SDK snippet names Claude Opus 5.6:

```java
var params = MessageCreateParams.builder()
    .model(Model.CLAUDE_OPUS_5_6)
    .maxTokens(1000)
    .addUserMessage(
        "What should I search for to find the latest developments in renewable energy?"
    )
    .build();
```

Look up the model that your code names in the Models overview, then set its capability and cost beside those of the other Claude models for your write-up.